# Questions after switching a streaming app to Claude Sonnet 5.6

These answers cover Claude API apps that stream with `display: "summarized"`, the value that puts a summary of Claude's reasoning, not the raw thinking, in each `thinking` block. They apply equally to Claude Opus 5.6.

**Our reasoning pane sits blank, then fills up. Is something broken?**
No. On Claude Sonnet 5.6 and Claude Opus 5.6, a block's summary is delivered once the reasoning in that block has finished. A streaming client sees a stretch without text, followed by `thinking_delta` events that hold the summary.

**Which parameter turns live summaries on?**
None does. No request setting makes these two models stream a summary while Claude is still thinking.

**Is the rest of the response held back too?**
Only the summary waits. Everything else streams in the ordinary way, including progress updates. A thinking block holds either reasoning or one progress update.

**What can we put on screen during the wait?**
Ask for thinking titles in place of summaries by setting `display: "titles"`. Each `thinking_delta` event that has text then carries one title, which shows the user what Claude is working on.

**A response hit `max_tokens` and its thinking block had no summary. Where did it go?**
Because the summary follows the end of the reasoning on these models, reasoning that gets cut off leaves the block without one. A limit such as `max_tokens` has this effect, and so does a refusal or an error.

**Would a non-streaming request have kept it?**
It would not. Interrupted reasoning on Claude Sonnet 5.6 or Claude Opus 5.6 produces a block with no summary whether or not the request streams.